**I want a "Back" button on my list of Claude Managed Agents sessions. Will the SDK's auto-pager handle reverse paging, like it does forward?**

It won't, because auto-pagination in the Claude client SDKs moves forward only. To go back, read `prev_page` from the response and pass it yourself as the `page` parameter of the next request. The `prev_page` field is the cursor for the previous page, and it is `null` on the first page, which is your cue to disable the button. You happen to be on the right endpoint: `GET /v1/sessions`, part of the beta Sessions API, is the only one in the Claude API that returns `prev_page`. Other list endpoints don't include that field.